In the Claude Compliance API, `marketplace_updated` is the activity type stating that an admin updated an organization marketplace. It is listed by `GET /v1/compliance/activities` and names the marketplace in `marketplace_id`. The optional `updates` array holds the setting changes applied in that update. Some updates, such as a sync, change no recorded setting, and for those the `updates` array is empty.